`sshHostAllowlist` is the setting that enables SSH remote sessions in Claude Desktop on third-party (3P). When it is set, the perimeter firewall must allow `downloads.claude.ai`. The perimeter firewall is the corporate network boundary that controls what a device can reach. Traffic to `downloads.claude.ai` is HTTPS on port 443, and the rule can match by hostname (SNI) with no path-level conditions.